**`refresh_token_reused` on a revoked connection, with a system actor. Meaning?**

It's one of the values of `reason` on the `platform_oauth_connection_revoked` activity, returned by the Claude API's compliance feed at `GET /v1/compliance/activities`. The OAuth connection, meaning the consent given to an OAuth app, was revoked because a refresh token issued through it was presented after that token had already been replaced or revoked. No person took the action, so the `actor` is a system actor instead of a member of your organization. The record's `oauth_connection_id` tells you which connection ended, `oauth_client_id` points to the app involved, and that app can no longer get new tokens through the connection.